An HVAC parts dealer has four months of sales data and summer is close. How should the order reflect a rush the data cannot show?

Without a year of history, the inventory-planner skill in Anthropic's Small Business plugin has Claude state how much history it has and ask one question. Its seasonality reference gives a model: "Give me a rough multiple and I will size the order to it. Otherwise I will plan on the current rate and we adjust as it moves."

Claude uses whatever the owner says and labels the buy list with the number's origin, for example: "Sized at 1.8x current velocity per your estimate, not from history." Velocity means the sales rate.

The label lets the dealer recalibrate next quarter. An unlabeled adjusted number, the reference says, is indistinguishable from a computed one six weeks later.